**Q: How do I cache my tool list in a Claude request? There's no text block to mark.**

No text block is needed. Put `cache_control` directly in a tool's schema, next to its name, description and input schema. That field sets a cache breakpoint, meaning Claude caches its work on everything up to that point. Placing it on the last tool therefore covers the whole list. In Python:

```python
tools = [
  add_duration_to_datetime_schema,
  get_current_datetime_schema,
  {
    "name": "set_reminder",
    "description": "Sets a reminder...",
    "input_schema": { ... },
    "cache_control": {"type": "ephemeral"}
  }
]
```

The first two entries are variables holding other tool schemas. With the breakpoint on `set_reminder`, all three definitions are cached, provided they reach the model's minimum cacheable length. This breakpoint doesn't cover the system prompt or messages.